**Telling a plan limit from a temporary throttle in Claude Code**

A `429` can mean a temporary throttle, or it can mean that a plan limit or spend cap was reached. Claude Code tells these apart by reading values that the upstream attaches to the response. It reads the same headers on successful responses so that developers signed in with claude.ai can see their usage against plan limits. Because successes and failures both matter, a gateway should relay these `anthropic-ratelimit-unified-*` headers unaltered on every response.